**Q: I'm writing the design doc for a Claude agent with slow tools. Is anything in the Messages API flatly incompatible with async tools, as opposed to merely limited?**

Three features are not available with async tools, which are tools whose calls can keep running and deliver a result later in the conversation:

* Compaction on demand, the feature behind the `compaction` parameter
* Batch processing
* The tool runner in the SDKs

The third one shapes your architecture the most. With no tool runner to drive the exchange, your code calls the Claude Messages API directly, and you build the async tool loop yourself. Keep the "unavailable" list separate from the "limited" list in your doc: message threads, server-side fallback, server tools, the MCP connector and programmatic tool calling are supported with limits.